"No cap!" reads the badge that a bicycle retailer's internal tool shows whenever a looked-up Claude limit has an empty amount. A code reviewer asks whether that label is always true.

It is not. In the Claude Enterprise Spend Limits API, `GET /v1/organizations/spend_limits/{spend_limit_id}` returns the one configured row that a `spend_limit_id` field points to. A null `amount` there means only that no numeric limit is set.

```python
client = anthropic.Anthropic()

spend_limit = client.beta.organization.spend_limits.retrieve(
    "spl_01AbCdEfGhIjKlMnOpQrSt"
)
amount = spend_limit.amount or "none"
```

This Python SDK snippet labels the empty case "none". The badge should rely on the member's effective row from `GET /v1/organizations/spend_limits/effective`, where `null` means unlimited and `"0"` means no use beyond the plan's included usage. Both reads need an Enterprise Admin API key with `read:spend_limits`; Claude Console organizations are not supported.